**Which plans and versions support installing Claude artifacts as apps? Is it paid only?**

It isn't limited to paid plans. Installing artifacts as apps, which puts an artifact Claude made into its own desktop window with its own icon, is rolling out in beta on the Free, Pro, Max, Ultra, Team, and Enterprise plans.

The version you need depends on your operating system:

- Claude for Mac: 6.28899.0 or later
- Claude for Windows: 6.28899.0 or later
- Linux: 18.19841.1 or later

Team and Enterprise organizations have admin settings as well. The feature is on by default on Team plans, apart from full access to the computer, and it is off on Enterprise plans until an owner turns it on.